Fonts, themes, animations and backgrounds are the four aspects of frontend design that get their own block of prompt text in the guide shipped with Anthropic's AWS re:Invent 2025 coding agent demo. An XML tag marks off every block: `<use_interesting_fonts>`, `<use_interesting_themes>`, `<use_animations>` and `<use_creative_backgrounds>`. All four live in `prompts/FRONTEND_AESTHETICS_GUIDE.md`, part of the GitHub repository `anthropics/riv2025-long-horizon-coding-agent-demo`, which is archived and no longer maintained.